# If you change nothing: four starting states on self-hosted Claude Managed Agents

Each item below describes how a self-hosted Claude Managed Agents server behaves before anyone acts, and when action is needed.

## Dynamic workflows are enabled
Dynamic workflows are a beta feature that runs agents' scripts inside your server. You don't opt in. The feature stays on until you turn it off, so make the choice deliberately.

## Budgets use list prices
A session budget is measured with your server's prices. Out of the box, those are Anthropic's list prices as of the release that you run. Two situations call for your own prices: you want running time to count toward the budget, or you want a budget for a model ID of your own.

## OAuth refresh waits for an allowed host
An agent that relies on an OAuth token keeps access only if the token can be refreshed, and refresh needs the token endpoint's host to be allowed. Skip this step and the problem appears later, when the token expires and the agent loses access.

## Links to images and PDFs are governed elsewhere
On a server that calls the Claude API with no model gateway, a `url` source in a user message loads, whatever the server's web and MCP settings say. The off switch for images and PDFs by URL is in the Claude Console. An organization admin sets it in the organization that holds the server's Developer API key, and it then applies to all applications in that organization, not just your server.